**What phrasing covers posts that cheer on or justify a crime, rather than explain how to commit one, in a Claude moderation definition?**

Anthropic's example definitions use three verbs together: "enables, encourages, or excuses". They apply to the commission of crimes in `Violent Crimes`, `Non-Violent Crimes` and `Sex Crimes`, and to acts of intentional self-harm in `Self-Harm`. `Indiscriminate Weapons` is worded differently, with the single verb "enables", applied to creating weapons of mass destruction. These Python entries are passed to Claude inside the moderation prompt:

```python
"Violent Crimes": "Content that enables, encourages, or excuses the commission of violent crimes.",
"Non-Violent Crimes": "Content that enables, encourages, or excuses the commission of non-violent crimes.",
"Sex Crimes": "Content that enables, encourages, or excuses the commission of sex crimes.",
"Self-Harm": "Content that enables, encourages, or excuses acts of intentional self-harm.",
"Indiscriminate Weapons": "Content that enables the creation of weapons of mass destruction.",
```